**Code review: moving a bucket registration script to Claude Platform on AWS**

This shell script registers an S3 bucket as External Storage (a bucket in the organization's own cloud account) through the beta Create External Storage endpoint. It is correct for the direct Claude API:

```bash
curl https://api.anthropic.com/v1/organizations/external_storage \
    -H 'Content-Type: application/json' \
    -H 'anthropic-version: 2026-10-21' \
    -H 'anthropic-beta: efs-2026-10-01' \
    -H "Authorization: Bearer $ANTHROPIC_API_KEY" \
    -d '{"provider_config": {"account_id": "111122223333", "bucket_name": "acme-safety-retention", "region": "us-east-1", "type": "aws"}, "user_profile_id": "uprof_01SDCCSbTxrXDpWc1phhtcfK"}'
```

The author proposed running it unchanged against Claude Platform on AWS. The reviewer asked for two changes.

**Host.** Replace `api.anthropic.com` with `aws-external-anthropic.$AWS_REGION.api.aws`. The path `/v1/organizations/external_storage` does not change.

**Authentication.** Remove the Bearer line. Claude Platform on AWS authenticates this request with AWS SigV4 request signing, which curl performs with `--aws-sigv4` and the AWS key pair passed in `--user`. Add the `x-amz-security-token` header for the session token and the `anthropic-workspace-id` header for the Workspace.

**Leave alone.** The JSON body, the `anthropic-version: 2026-10-21` header and the `anthropic-beta: efs-2026-10-01` header carry over as they are. The beta header is required, so it must survive the edit.

The revised script:

```bash
curl https://aws-external-anthropic.$AWS_REGION.api.aws/v1/organizations/external_storage \
    -H 'Content-Type: application/json' \
    -H 'anthropic-version: 2026-10-21' \
    -H 'anthropic-beta: efs-2026-10-01' \
    --aws-sigv4 "aws:amz:$AWS_REGION:aws-external-anthropic" \
    --user "$AWS_ACCESS_KEY_ID:$AWS_SECRET_ACCESS_KEY" \
    -H "x-amz-security-token: $AWS_SESSION_TOKEN" \
    -H "anthropic-workspace-id: $ANTHROPIC_AWS_WORKSPACE_ID" \
    -d '{"provider_config": {"account_id": "111122223333", "bucket_name": "acme-safety-retention", "region": "us-east-1", "type": "aws"}, "user_profile_id": "uprof_01SDCCSbTxrXDpWc1phhtcfK"}'
```